**I assumed the knowledge-wiki quickstart ran every agent on the same Claude model. Is that right?**

No, the recorded run split the work between two models, which are the quickstart's defaults. Claude Haiku 5.5 powered the agents that read the documents. Claude Sonnet 5.5 powered the lead agent and also the raw-documents baseline, the analyst that answers by searching the filings directly with no wiki. This is the configuration behind the recorded result in the `anthropics/claude-quickstarts` notebook: the `core` tier of 8 filings, built in 23 minutes for about $16 at list price. Picking other models is one of the things that will change what your run costs.